Claude Cowork, according to Anthropic's product guide, gives users hours back in their week. The reason the guide offers is that Claude tackles the context-gathering and tedious work a person would usually skip or push off. The guide makes a second claim about decisions: with Claude Cowork they are grounded in everything relevant, "not just the three tabs you happened to have open."